**Two Physician-Builders Compared: Graham Walker and Michał Nedoszytko**

Anthropic's webinar "Claude Code for Healthcare: How Physicians Build with AI" features two doctors from different specialties. The table sets their listed credentials side by side.

| | Graham Walker | Michał Nedoszytko |
|---|---|---|
| Degrees | MD | MD, PhD |
| Clinical role | Emergency medicine physician | Cardiologist at Cliniques de l'Europe |
| Also listed as | Co-founder of MDCalc and Offcall | Claude Code Hackathon winner |

**Where they differ.** Walker's field is emergency medicine, and his speaker listing names two ventures that he co-founded, MDCalc and Offcall. Nedoszytko's field is cardiology. His listing names Cliniques de l'Europe as his institution and records that he won a Claude Code Hackathon.

**What they share.** Both physicians appear in the webinar as builders. Anthropic names them as examples of healthcare professionals who are using Claude Code, along with Claude Cowork, to build clinical applications. The point that Anthropic makes about such professionals is that they do this without extensive coding backgrounds.

**Who joins them.** The third featured speaker is Daisy Hollman, who is listed as a member of the Claude Code team at Anthropic. The speaker list therefore pairs two doctors who use Claude Code with one person from the team behind it.